Moving guests between tables is easy to get wrong, so a wedding seating planner built on claude-opus-5-6 checks every call twice. One check confirms that the function exists, and another confirms that the arguments have the right shape. The developer wants to know which of these the Claude API can promise.

Strict tool use covers both, under one condition. Each tool, such as `move_guest` or `add_table`, gets `"strict": true` in its definition. When the response's stop reason is `tool_use`, two guarantees hold. First, the `input` of a tool call strictly follows that tool's `input_schema`, the JSON Schema describing its arguments. Second, the tool `name` is always valid, meaning that it comes from the tools provided in the request or from server tools.

Both promises are tied to that stop reason, so the planner should confirm that it is `tool_use` before rearranging any seats.